A résumé-polishing site finishes a small trial of Claude Sonnet 5.6 and wants to move its main workload over from Claude Sonnet 5.5. The developer knows the two models share capacity and plans to flip a switch at peak hour.

The sharing is real. Models in the same Claude API rate limit group pool their requests per minute (RPM), input tokens per minute (ITPM) and output tokens per minute (OTPM), and any limit increase or workspace rate limit covers the group as a whole.

Ramp limits are the exception. A ramp limit caps how fast an organization's token usage on a model can grow, and each model keeps its own. Heavy usage of Claude Sonnet 5.5 doesn't raise the ramp limit for Claude Sonnet 5.6, so an abrupt switch can return 429 errors. The safer plan is to shift traffic gradually.